While debugging an older Go integration for a podcast production service, a developer looks at the responses to its uploads to Claude. The end-date value appears for some show notes and is missing for others. Every one of these requests sends the header value `files-api-2025-04-14`.

That older beta header explains the pattern. Claude Files API requests that send `files-api-2025-04-14` get the expiry value, called `ExpiresAt` in the Anthropic Go SDK, back only when an expiry is set on the file. Show notes uploaded without `ExpiresInSeconds` have none, so the value does not come back for them.

The Files API is now out of beta, and Go code should use `client.Files` with no beta header. This needs SDK 1.65.0 or later. On that path, a file with no expiry has `ExpiresAt` equal to the zero `time.Time`.